A marketing lead at a travel company types a question about flight deals into an AI assistant and notices that her brand never comes up in the answer. She wants to know how her company appears in these results and what to publish to change that.

AirOps, a North American software startup, works on this problem for marketing teams at companies such as Ramp, Kayak, Chime, Carta and Rippling. It works with customers to measure their visibility in AI search, find high-impact content opportunities and produce content at scale. Anthropic's case study of the company describes Claude as powering two sides of the AirOps platform. Claude writes long-form content that has to meet a rigorous quality bar, and Claude also evaluates that content before it ships.